A support engineer named Aiko is reading logs from a Claude Agent SDK agent. The log says the Slack server was `pending`, yet a few turns later Claude posted a Slack message without trouble. She starts drafting a bug report about the wrong status.

The status was accurate. The init message, the `system` message with subtype `init`, reports each MCP (Model Context Protocol) server's status as of the moment Claude Code sends it. It is a snapshot of that instant. A server still connecting when the first turn starts shows `pending`, continues connecting in the background, and Claude can use its tools once the connection completes.

If Aiko wants the snapshot taken later, she can set `MCP_CONNECTION_NONBLOCKING` to `0`, which makes startup wait for the connection batch, up to 5 seconds by default, before the init message goes out.